Lucía builds a reporting command for analysts who mostly want to type its name and get a result. A few power users, however, need a different format or a saved file.

For distributed Claude Code slash commands, the marketplace guide in the plugin-dev plugin's command-development skill recommends sensible defaults, written with shell default expansion, where the value after `:-` applies if nothing was set. Its template uses `${FORMAT:-json}`, `${OUTPUT:-stdout}` and `${VERBOSE:-false}`, and notes that "These defaults work for 80% of use cases."

Users have two ways to override them. One is passing arguments:

```
/command --format yaml --output file.txt --verbose
```

The other is setting values in the YAML frontmatter of `.claude/plugin-name.local.md`:

```yaml
---
format: yaml
output: custom.txt
verbose: true
---
```

Lucía's casual users get JSON on standard output, while her power users choose either route.